A finance analyst at a mid-sized company has been asked a simple question before the quarterly review: how much has the organization been consuming through Claude, and has that amount risen or fallen across the past several weeks? One total will not answer it, because she needs to see the figures laid out over time.

The Claude API has an endpoint for this, titled "Get Token Usage Over Time". It appears on the Usage Report page of Anthropic's beta organization analytics documentation. Its job is to return token usage over time across a date range, which matches the trend she wants. It is called with the GET method at this path:

```
GET /v1/organizations/analytics/usage_report
```

One caution belongs in her notes to the engineer who will make the call: Anthropic's documentation labels this endpoint [Legacy].